**Q: I teach middle school and I'm curious which education products use Claude. Who's on Anthropic's list?**

The Education category of Anthropic's "Powered by Claude" directory includes MagicSchool, Notability and StudyFetch. MagicSchool is an AI platform built for K–12. Its listing says it is used by over 6 million educators and offers curriculum-aligned tools, district-level safety and AI literacy for students. Notability provides a note-taking toolkit with study features meant to help users learn their content more quickly. StudyFetch is an AI-powered learning platform that helps students create interactive study materials, flashcards and quizzes from their course content. Of the three, MagicSchool's listing is the one that addresses teachers and schools directly.